**Codetenet: just one skill inside?**

Yes. The Codetenet plugin in the Claude marketplace, made by Kasadara Technology Solutions, includes a single skill, and its name is `software-engineering`. The skill's description says it reviews or improves software engineering decisions and code quality, drawing on established principles and laws to do so. It is meant to be used when a user asks for things like an architecture evaluation, implementation planning, a code review or debugging help. Someone asking for a review of a proposed system design, or for a plan before building a feature, is making the kind of request the skill's description names.